**Q: What does a full Zoom Windows SDK program look like from startup to cleanup? Headers and call order, please.**

The complete C++ example in the Zoom plugin's Windows message loop guide includes `<windows.h>`, `<zoom_sdk.h>` and `<auth_service_interface.h>` and uses the `ZOOM_SDK_NAMESPACE` namespace. Its `main()` sets the web domain, initializes the SDK and creates the authentication service:

```cpp
InitParam initParam;
initParam.strWebDomain = L"https://zoom.us";
InitSDK(initParam);

IAuthService* authService = nullptr;
CreateAuthService(&authService);
```

Next it authenticates while pumping Windows messages, which the SDK needs in order to deliver callbacks. After that succeeds, it runs the main message loop, and when the loop ends it calls `CleanUPSDK()` as the last SDK step.